**Q: Sometimes our Claude support chatbot answers a different question than the customer asked. Is there a metric for misreading people?**

Yes, it is called query comprehension accuracy. It evaluates how accurately Claude interprets customer inquiries across various topics.

To measure it, pull a sample of conversations and review each one. Check whether Claude correctly read the customer's intent, identified the critical next steps, and understood what a successful resolution would look like. In a car insurance chatbot, for instance, a reviewer would check that Claude recognized a customer's interest in getting a quote and moved toward the questions needed to produce one. The suggested target is a comprehension accuracy of 95 percent or higher. Keep this separate from response relevance, which rates the reply itself and has a target of 90 percent or above.